The `global` prefix in `global.anthropic.claude-opus-5-6`, the Amazon Bedrock ID for Claude Opus 5.6, allows AWS to route requests worldwide. Requests stay within a single geography only when the ID carries that geography's prefix. Claude Opus 5.6 might not take the prefix an application uses today, so check which prefixes the model takes before switching.